A recipe-scaling service in Java has always given Claude a fixed number of tokens for reasoning. After the team switches to Opus 4.7, every request comes back as a 400 error, although only the model id changed.

The cause is the fixed thinking budget, written in the Claude Java SDK as `ThinkingConfigEnabled.builder().budgetTokens(N)`. It is removed on Fable and Mythos 5, 5.1 and 5.2, on Opus 4.7 and later, and on Sonnet 5 and later, and the Claude API returns a 400 when those models receive it. On Opus 4.6 and Sonnet 4.6 the budget is deprecated.

Its replacement is adaptive thinking, in which Claude decides when and how much to think. The team changes one line on the `MessageCreateParams` builder:

```java
// Before: 400 on Opus 4.7
.thinking(ThinkingConfigEnabled.builder().budgetTokens(N).build())

// After
.thinking(ThinkingConfigAdaptive.builder().build())
```